**`read_network` (Claude Messages API browser toolset)**

`read_network` is a browser toolset action in the Claude Messages API that returns a tab's recorded network requests, one line per entry. Each entry covers the method, URL, status, MIME type and timing. The output includes requests recorded since the driver attached to the tab and since the last read. For a tab that predates the attach, an empty result does not mean there was no traffic. Its input type, `BrowserReadNetworkInput`, has one optional field:

```
BrowserReadNetworkInput
  tab_id: optional string or null
```